Someone who uses the product daily and advocates for it internally is a Champion. The person with budget authority, who may not use the product directly, is the Economic Buyer. A contact who evaluates fit and integration and influences technical decisions is the Technical Evaluator. These are three of the five personas in the Spark persona classification, defined in the Contact Signals guide of the partner-built Common Room plugin for Claude.